Two tool names, `search_experiences` and `get_experience_details`, make up the full tool list of one travel app in the Claude marketplace. Both belong to Viator, the app whose tagline is "Book travel experiences around the world" and which lets Claude users search a catalog of tours, attractions and experiences in natural language.